18 MB on Vertex and 11 MB on Bedrock are the conservative thresholds that the computer-use-best-practices demo in anthropics/claude-quickstarts sets for its serialized message list. They exist because both providers cap request-body size, a restriction absent from the first-party API. Going over the threshold cuts the retained screenshots down to `cfg.image_prune_min` and restarts the interval cycle, so the following turns begin small. The check lives inside the demo's image pruner.